Referees' assistants at an amateur football league use Claude, and the league's developer wants to recognize web lookups and calls to the fixtures server. He splits one identifier on underscores to get a name and a date, and uses another as a database key.

Inference hooks, offered only to Claude Enterprise organizations, gives his AI security server both identifiers in the `tool_info` of each tool call. `tool_type` is the versioned type of a tool that Anthropic defines. It is present on every platform tool (one the Claude API runs) and some client tools. It must be matched exactly, with no name or date parsed out:

```python
is_search = info.get("tool_type") == "web_search_20250305"
```

`toolset_name`, present on some tools, names the server or group a tool belongs to, as `"crm"` does for an MCP server's `crm_search` tool. It isn't a stable identifier, so it makes a poor key.